`pitch-agent` is the investment-banking template among the Claude Managed Agent templates in Anthropic's `anthropics/financial-services` repository. It turns comps, precedents and an LBO (leveraged buyout) analysis into a branded pitch deck. Its steering event, the message that directs the deployed agent's session, has this form:

```
Build pitch book: <target> / <acquirer>, thesis: <text>
```

The agent has three leaf workers, or subagents: researcher, modeler and deck-writer. Of these, deck-writer alone has the `Write` tool.